# Saved sign-ins for `server: "microsoft365"` in Claude Desktop

`managedMcpServers` entries with `server: "microsoft365"` changed how they store sign-ins in Claude Desktop v4.29.0 (2026-10-27). Each user's saved sign-in began to be kept per `tenantId`, `clientId`, `azureCloud` and `continuousAccessEvaluation`. A change to any one of those four values starts users from a fresh sign-in. Users who had already connected had to sign in again once after this update.